A developer on a university library search tool, where Claude summarizes the results, has started gluing labels such as "Question:" and "Abstract:" onto text before converting it to vectors. She hopes this tells the embedding model which side of the search each text is on.

Voyage AI, an embeddings provider (Anthropic offers no embedding model), already does this through the `input_type` parameter, which prepends a prompt before embedding:

- `input_type="query"` adds `"Represent the query for retrieving supporting documents: "`
- `input_type="document"` adds `"Represent the document for retrieval: "`

She can pass plain text in Python:

```python
import voyageai

vo = voyageai.Client()
q = vo.embed(["How do plants make oxygen?"], model="voyage-4", input_type="query")
```

The text actually embedded is "Represent the query for retrieving supporting documents: How do plants make oxygen?" Stored abstracts use `input_type="document"` and receive the other prompt.